Priyanka manages a small translation bureau where half the staff use Macs and half use Windows PCs. She pays for a Claude subscription and wants to know whether her team can start handing over multi-step office work without waiting for a special invitation.

They can. On April 9, 2026, Anthropic announced that Claude Cowork was generally available on all paid plans. That same day, Claude Cowork and Claude Code on Desktop became generally available on every paid plan for both macOS and Windows. Both products run through the Claude desktop app, so each person on Priyanka's team downloads that app from claude.com/download. A paid plan and a macOS or Windows machine are the conditions the announcement names, and her mixed office meets them on either operating system.